On a small server behind a board game shop's online store, a log checker reads Anthropic's public keys from a local file. One day a signed statement arrives with an extra signature whose 4-byte prefix matches nothing in that file.

This can be an added key. In the Access Transparency transparency log (beta, Compliance API), Anthropic can add a signing key beside the current one, and `log_keys` lists such a key after it starts signing. A verifier may fetch the key set on every run or hold it locally. One that holds it locally re-reads the endpoint on meeting a signature whose `key_hash` it lacks:

```bash
curl --fail-with-body -sS \
  "https://api.anthropic.com/v1/compliance/transparency_log/keys" \
  -H "x-api-key: $ANTHROPIC_COMPLIANCE_ACCESS_KEY" \
  -H "anthropic-version: 2026-10-21"
```

The shop's developer adds that refresh and checks the new key's `fingerprint` against Anthropic's published key fingerprints, because a key missing there is not legitimate whatever the endpoint returns.